**Does the cloudflared piece of an MCP tunnel reveal anything about our network to a third party?**

It reveals some connection metadata, but no payloads. MCP tunnels on Claude Platform (research preview) use Cloudflare for the outbound transport, and cloudflared is Cloudflare's tunnel connector running in your network. Cloudflare receives four kinds of metadata:

- the egress IP address of the host that runs cloudflared
- a cloudflared host fingerprint
- connection timing and byte-volume
- the `*.tunnel.anthropic.com` subdomain assigned to your tunnel

The contents of Model Context Protocol (MCP) requests and responses stay unreadable to Cloudflare. For this research preview Cloudflare acts as a subprocessor, and Anthropic's agreement with Cloudflare restricts how it can use this telemetry.